Before saving, an admin screen at a fitness wearables company should highlight which GitHub repositories in an edited list are new, since those can trigger a rejection. The developer first compared against a copy cached last week, which risks marking the wrong rows.

The Claude Tag API, a beta for Claude Enterprise organizations only, has a precise rule. Repository errors, such as `repository_not_available`, have status `400` and come from a request with an added repository entry. An entry counts as added when a current read doesn't show it in the same list. A Bundle has a write access list, `repositories`, and a `read_only_repositories` list, so each is compared separately against a fresh read:

```python
added = [r for r in edited_list if r not in same_list_from_current_read]
```